A word map covering definition / example / non-example / sentence supports vocabulary in context, while a T-chart or Venn with labeled categories supports compare/contrast work. For analysis of author's craft or structure, students receive an annotation guide with the frame "The author does ______ to ______". Comprehension splits by text type: a main idea + evidence organizer for informational reading, and for narrative reading a story map of character / problem / event sequence / resolution. These are primary scaffolds assigned by the ELA (English language arts) table in Anthropic's `k12-lesson-differentiation` skill.